**Q: Our MCP tunnel in Claude Enterprise is acting up. Should I just rerun setup or revoke the CA to get a clean slate?**

No. Running setup again and revoking a certificate authority (CA) are repair actions for MCP tunnels in Claude Enterprise, and you should do either one only when a step or a fix tells you to. Neither is a general first move for a misbehaving tunnel.

When a repair involves the tunnel's page in claude.ai, an Owner opens it. Owner here means someone who holds either the Owner role or the Primary Owner role. That person goes to **Organization settings > Tunnels** at https://claude.ai/admin-settings/tunnels and opens the tunnel's page from there.